A freelance web developer is building an app for Zoom Contact Center on the Zoom Apps SDK. He is unsure what the app should do first, and which value should identify the data it saves.

The samples validation in the contact-center skill of the Zoom plugin for Claude, a partner-built plugin in anthropics/knowledge-work-plugins, lists a confirmed lifecycle for a Contact Center App on the Zoom Apps SDK:

1. Configure capabilities.
2. Query engagement context and status.
3. Subscribe to engagement change events.
4. Persist state by `engagementId`.

The developer starts by configuring capabilities. His app then asks for the engagement's context and status and subscribes to events that report engagement changes. Whatever it saves is stored under the identifier `engagementId`. The plugin lists this pattern as confirmed in its lifecycle and architecture checks against Zoom's samples and packages.